Claude Tag API requests for Bundles work with the `beta_claude_tag_bundle` object on `beta/organization/claude_tag/bundles`. That object carries a Bundle's name, description, and instructions, and it leaves out the access that the Bundle grants. The API is a beta whose header is `experimental-claude-tag-2026-10-21`, and only Claude Enterprise organizations can use it.